**Contributing to the open standard for agent skills**

Anyone in the wider ecosystem who wants to discuss or contribute to the standard for packaging agent capabilities as `SKILL.md` folders can join the conversation on Discord or in the GitHub repository at github.com/agentskills/agentskills. Outside contributions are welcome because Anthropic, the format's original developer, published it as an open standard. Adopted since then by an increasing number of agent products, the standard is named Agent Skills.